SKILL.md is the required file of every Claude Code plugin skill, and step 4 of the workflow in plugin-dev's skill-development skill says what belongs in it. The YAML frontmatter carries a third-person description ("This skill should be used when...") with trigger phrases, meaning specific phrases that users would say. The body stays lean at 1,500-2,000 words and is written in imperative form. The file also references its supporting files. In step 5, the author adds the contents of `references/`, `examples/` and `scripts/` as needed.